**When a WSL Code session won't start with AWS sign-in**

If Claude Desktop refuses to start a Code session in Windows Subsystem for Linux (WSL) on a deployment that uses Claude Platform on AWS with AWS sign-in, two conditions are worth checking. The app needs to be version 20.10192.0 or later, since older versions can refuse such sessions. The WSL distribution also needs the Windows drive mounted, which is its default state. With both in place, AWS sign-in works for WSL Code sessions.